A sawmill's cutting-list agent works an old desktop program through the keyboard. The mill's input library understands only certain key names and quietly does nothing with the rest, so a bad call looks like a success.

The developer assumed calls were validated before reaching his code. With the computer toolset in the Claude TypeScript and Python SDKs (beta), he shouldn't rely on the SDK for input checks. His driver, the class that operates the desktop, checks the fields it uses and refuses what it can't run: throw `ToolError` in TypeScript, or raise it in Python. The model, here `claude-opus-5-6`, reads the message and can send a corrected call.

```typescript
import { ToolError } from "@anthropic-ai/sdk/helpers/beta/toolsets";

protected override async key(
  ctx: BetaToolsetCallContext,
  input: BetaComputerKeyInput
): Promise<void> {
  // KNOWN_KEYS is the developer's own set of key names
  if (!KNOWN_KEYS.has(input.text)) {
    throw new ToolError(`Unsupported key: ${input.text}`);
  }
  await this.display.press(input.text, input.repeat ?? 1);
}
```

Python imports it with `from anthropic.tools import ToolError`.